**Migration checklist: moving a tool-calling agent to Claude Sonnet 5.5 or Claude Haiku 5.5**

Many agent harnesses on the Claude Messages API let people keep typing while tools run. A harness built for Claude Opus 5.6 may forward that typing in a mid-conversation system message, which is a `role: "system"` entry appended to `messages`. Review these four points before changing `model` to `claude-sonnet-5-5` or `claude-haiku-5-5`.

1. **Locate every system message that follows tool results.** Claude Sonnet 5.5 and Claude Haiku 5.5 are trained to resist prompt injection that arrives through tool results. Either model might regard a system message in that position as untrusted text and not act on it.

2. **Move the user's words into the user turn.** Add them as a `text` block inside the `user` message that returns the results, after its final `tool_result` block:

```json
{
  "role": "user",
  "content": [
    { "type": "tool_result", "tool_use_id": "toolu_01", "content": "12 passed, 0 failed" },
    { "type": "text", "text": "Also update the changelog before you finish." }
  ]
}
```

3. **Split off anything your application wrote.** Reminders and other notices from the harness still travel in a system message, placed after the `user` message shown above. If existing code joins a notice and the user's words into one string, change it: the two must never share a block.

4. **Lower the reminder rate on Claude Sonnet 5.5.** Some harnesses attach a turn-scoped reminder after each round of tools. That is a system message with `clear_at` set to `"next_user_message"`, a beta feature behind the `mid-conversation-system-clear-at-2026-08-21` header. Claude Sonnet 5.5 might ignore a reminder that comes after every single tool result, so send it less often on that model.